A wedding planner invited Tomasz, a caterer, to a guest-count sheet made with Claude Sheets. He has been copying rows into a separate conversation with Claude to get help with them, and on his phone he can't find any better way.

People invited to a sheet made with Claude Sheets, or a doc made with Claude Docs, can ask Claude to work on it with them directly. The control is a button at the top of the doc or sheet labeled "Start chat." After Tomasz has started a chat, the same button reads "Chat." His phone is the obstacle: for a sheet, the button isn't in Claude Mobile. He should open the sheet in a browser, click "Start chat" at the top, and ask Claude for help there.